# Five mistaken beliefs about failures in the Anthropic TypeScript SDK

**"`APIError` is the root of every SDK error."** The root sits one level higher: `AnthropicError` is the parent of `Anthropic.APIError`. Subclasses of `APIError` cover failed connections and 4xx or 5xx responses from the Claude API. When the SDK itself fails, such as when it declines to send a long non-streaming request, it throws a plain `AnthropicError`, which an `APIError` check does not match.

**"An `APIError` always means the network or the API went wrong."** `APIUserAbortError` is the exception. It matches an `APIError` check, but it comes from your own code aborting a request through the `signal` option (an `AbortSignal`) or calling `abort()` on a `client.messages.stream()` stream.

**"The first timeout throws."** With default settings it triggers a retry. `maxRetries` is 2, each of the three attempts gets 10 minutes, and only a timeout on the last one produces `APIConnectionTimeoutError`. That class extends `APIConnectionError`.

**"`timeout` only measures how quickly the server starts answering."** That describes streaming requests and file downloads, where the limit covers the wait for response headers. A non-streaming response gets its headers when it is complete, so there the limit spans all of Claude's response time, plus reading the body.

**"Retries always follow a fixed backoff schedule."** The response gets the first say. If it includes a `retry-after` header, the SDK waits that long before the next attempt. A short exponential backoff is the fallback.